Before letting a plugin's tests run shell commands on his laptop, Gabriel wants to know what those commands could touch. He had considered copying his home folder somewhere safe first.

When `Bash` is granted in any form to `claude plugin eval` (Claude Code v2.1.269 or later), each command runs under Claude Code's OS-level sandbox, which sets three limits:

- Writes are confined to the run's workspace.
- His home directory and Claude Code configuration can't be read.
- Network access reaches only domains granted through a `WebFetch` domain rule.

```bash
claude plugin eval . --allow-tools "Bash(npm test *)" "WebFetch(domain:example.com)"
```

The machine needs a sandbox backend, or runs are refused. Scaffold scripts (run with `--scaffold`) and real MCP server processes run as Gabriel outside the sandbox, and the plugin itself runs as him too.